`locals` is a key at the top of a Claude Approvals policy file, `.claude/approvals.yml`, the file that says who has to approve a pull request and when Claude may approve it. Each entry under `locals` gives a name to a value so that rules can reuse it. A local can hold text, a number, `true` or `false`, a list, or one map. To refer to it, write `"@name"` where the value belongs. To copy a whole map into a rule, name the local in that rule's `use` key.

```yaml
locals:
  payments_owner: { count: 1, from: [acme/payments, "!pr/authors"] }
```